**Q: I'm new to packaging plugins for Claude Desktop. Could someone show me a full manifest for a plugin that staff must have and can't remove?**

Here is one for a plugin named `code-reviewer`, deployed to Claude Desktop on 3P through `org-plugins/`, the system-wide folder where administrators place organization plugins. Save it as `.claude-plugin/plugin.json` inside the plugin's folder:

```json
{
  "name": "code-reviewer",
  "version": "1.0.0",
  "description": "Internal code review assistant",
  "installationPreference": "required"
}
```

The last field is what makes the plugin mandatory. With `"installationPreference": "required"`, the plugin installs automatically for every user, and Claude Desktop hides **Uninstall**. Should a user's copy be removed anyway, the plugin reinstalls at the next sync, which runs at launch or when a session starts.